A PRD, or product requirements document, can be built from a generic template or from actual usage figures and what customers have said. Anthropic says its own product managers get the second kind. Usage numbers are pulled by Claude, customer feedback that bears on the document is surfaced by Claude, and the draft follows the team's PRD structure. The setup behind this is plugin stacking in Claude Cowork, where the productivity, data, sales and product plugins are used together. Anthropic gives this account in its guide "How teams at Anthropic use Claude Cowork."